Someone reading a plant's setup can learn whether a labor rate or burden rate exists without seeing the figure itself. A confirmed rate appears with the person who gave it and the date, a rate held in an environment variable appears as "set in environment", and a missing one appears as "not set". Only a placeholder rate may display its value, since it is an assumption and not the plant's real figure. This by-state display is the rule for the setup summary and config profile page in the Claude for Manufacturing plugin's onboarding config profile contract.